Symlinks, `..` segments, absolute paths outside the project and URL-encoded traversal such as `%2e%2e%2f` are all ways for a file operation to leave its intended directory. The defense is a fixed project root: before running any command, canonicalize the location with the language's built-in path utilities (in Python, `pathlib.Path.resolve()` and then `.is_relative_to(root)`) and reject whatever falls outside. Calling `open()`, `writeFile` or `unlink` on the unchecked value is never acceptable. This applies to `path` in the Claude API's text editor tool, which is untrusted model output.